Organization plugins are an optional part of an MDM (mobile device management) rollout of Claude Desktop on third-party inference, the setup in which the app runs on an organization's own inference provider. An administrator who distributes them pushes the plugin bundles to the org-plugins directory on each device, alongside the configuration profile. Claude Desktop picks up the plugins the next time it launches.